**Scheduling work from the Code tab and attaching files over SSH**

In third-party (3P) deployments of Claude Desktop, Cowork had local scheduling before the Code tab did. Code caught up on 2026-09-02, gaining the Scheduled page and a command for it, `/schedule`, under the feature known as local scheduled tasks. Users who wanted to attach a file in an SSH Code session gained that option the same day. Both additions shipped in v1.44121.1.